Create endpoints in Claude Managed Agents accept up to 300 requests per minute for each organization. This group includes, for example, the endpoints that create agents, sessions, and environments. The limit stands apart from the Messages API rate limits, which are measured in requests, input tokens, and output tokens per minute for each model class. Managed Agents read endpoints, such as retrieve, list, and stream, have a different limit of 1,200 requests per minute.